A museum's audio-guide scripts are drafted by a Claude-powered tool with a dozen eval cases, too few to hold any back. After three rounds of prompt changes the score is up on every repeat run, and the developer's manager wants the figure for a launch announcement.

The `/claude-api hillclimb` workflow in Claude's `claude-api` skill draws a line here. When there is no held-out set, meaning no cases hidden from the analyzer that reads transcripts and proposes changes, the report labels per-round scores as directional. An improvement that holds across reps, the repeated runs of each prompt, is real signal, so she can keep building on her change. The headline is still a number to iterate on and not a number to publish, because it comes from the same pool of cases that guided the edits.